# Uploading and Downloading Chat Files Compared: Zoom Video SDK for Web

The Zoom Video SDK for Web moves files through its chat client, `chatClient`, which comes from `client.getChatClient()` on the main client. The chat guide in the partner-built Zoom plugin for Claude shows both directions, along with two calls that describe the feature itself. `chatClient.isFileTransferEnabled()` reports whether file transfer is on, and `chatClient.getFileTransferSetting()` returns its settings, among them `maxFileSize`.

| | Upload | Download |
|---|---|---|
| Method | `sendFile(file, userId)` | `downloadFile(messageId, fileUrl)` |
| Purpose | Sends a file to a specific user | Downloads a file from a message |
| Awaited result | A function that cancels the upload | A cancel function, or a blob when `true` is the third argument |
| Progress event | `chat-file-upload-progress` | `chat-file-download-progress` |
| Payload fields | `fileName`, `progress`, `status`, `fileSize` | `fileName`, `progress`, `status`, `fileBlob` |

Both events share three fields and differ in the fourth. For an upload, `progress` is a percentage, and the example logs completion when `status` is `'success'` and failure when it is `'fail'`. For a download, the file counts as ready only when `status` is `'success'` and `fileBlob` is present.

The blob form of the download is meant for display. `URL.createObjectURL(blob)` turns the blob into a URL that can show an image or serve as a download link.

```javascript
// Upload
const file = document.getElementById('fileInput').files[0];
const userId = 12345;
const cancelFn = await chatClient.sendFile(file, userId);
// cancelFn();

// Download as a blob
const messageId = 'msg123';
const fileUrl = 'https://...';
const blob = await chatClient.downloadFile(messageId, fileUrl, true);
const url = URL.createObjectURL(blob);
```